Eleven Claude models share one earlier, beta version of the computer use tool for desktop control. On the Opus side they are Claude Opus 4.5, 4.6, 4.7, 4.8 and 5; on the Sonnet side, Claude Sonnet 4.6 and 5. Claude Fable 5, Claude Fable 5.1, Claude Mythos 5 and Claude Mythos 5.1 complete the list, apart from additional models on Amazon Bedrock. The version they accept is `computer_20251124`, sent with the beta header `computer-use-2025-11-24`.